`expires_in_seconds` fixes a Claude Files API file's expiry at the moment of upload, and the setting can't be changed afterward. The value is a whole number of seconds, and the count starts from the upload. The lowest accepted value is 3,600, which is 1 hour; the highest is 7,776,000, which is 90 days. One caution applies to data handling: expiry is not a guaranteed-deletion control.

```typescript
await client.files.upload({
  file: await toFile(fs.createReadStream("report.pdf"), undefined, {
    type: "application/pdf",
  }),
  expires_in_seconds: 3600,
});
```